**Which plans get the unified Cowork and chat first?**

Pro, Max, and Ultra come first. When Anthropic announced in its Claude changelog that Claude Cowork and chat were becoming one Claude, it said the change would roll out to those three plans over the weeks after the announcement, on web, desktop, and mobile. Team and Free plans were to follow them. Anthropic addressed Enterprise separately: it said Enterprise admins would be told at least 30 days before anything changed for their organization. The change being rolled out makes everything Cowork does available from any conversation.